**What does Claude actually get out of the files I add to a project: everything in them, or just the words?**

In a classic Claude project, it is the words, with one exception. Files there are handled by text extraction only, meaning Claude pulls out their text. Multimodal PDFs are the exception to that text-only rule. Keep length in mind as well: additional token limits may apply to uploaded files based on how long the extracted content is, so the file size cap isn't necessarily the only limit a text-heavy file faces. These rules describe classic projects, and the new version of projects has different limits.